A video-captioning service finishes each job in its own agent session, and working files fill cluster storage. The operator wants each job's disk space back soon after it ends.

In self-hosted Claude Managed Agents on Kubernetes, the way to free one session's `/workspace` volume is to archive the session after its turn ends. The dispatcher, which polls the server for work and assigns sandbox pods, usually deletes the volume within about 5 minutes. The same rough timing applies when an error ends a session. Deleting a session frees its volume as well, usually within 20 minutes.

If volumes linger past those times, the dispatcher's connection is worth checking. It frees no volumes while it can't reach the server, or while the server refuses its environment key. With a storage class whose reclaim policy is `Retain`, the disk and files outlast the deletion.